An identifier beginning with `slws_` is what tells the Claude API which Slack workspace to update when Claude Tag settings are changed. It goes in the URL rather than in the request body, as the last segment of `/v1/organizations/claude_tag/slack_workspaces/{id}`. On the beta Update Slack Workspace endpoint, which is called with POST, this string is the path parameter named `id`.